Devon coordinates shifts at a software support desk. By the time he exports a spreadsheet of team activity and pastes it into an AI assistant, the numbers describe a morning that is already over. He wants an assistant that works from current information about his staff.

The Hubstaff MCP server is aimed at that problem. According to its listing in the Claude marketplace, it "enables AI tools to understand and work with workforce data in real time." The claim has two parts that matter to Devon: the AI tool can both understand the data and work with it, and it does so in real time.

That description is the listing's own. Devon can find it at claude.com/marketplace/plugins/hubstaff, under the tagline "AI-ready workforce insights," and connect Hubstaff through the "Add to Claude" link there.